**How do I authenticate Claude Code with claude.ai in an automated job where nobody can run `/login`?**

Generate an OAuth access token with `claude setup-token`, then supply it in `CLAUDE_CODE_OAUTH_TOKEN`. That variable is the alternative to `/login` for SDK and automated environments.

```bash
claude setup-token
```

In the job's environment:

```bash
export CLAUDE_CODE_OAUTH_TOKEN="your-access-token"
```

Two rules govern where it counts. The token takes precedence over keychain-stored credentials, so on a machine where credentials are already in the keychain, the variable wins. It is also ignored in project and local settings, which means adding it to the `env` block of either one has no effect.